**When a model is missing from the `bedrock-mantle` list**

A board-game publisher wants Claude Fable 5.2 to answer rules questions. Its developer scans the models supported on the `bedrock-mantle` endpoint, finds Claude Fable 5.1 but no 5.2, and concludes that AWS doesn't carry it. Amazon Bedrock has two endpoints for Claude, and their model lists differ. `bedrock-mantle` serves the Messages API at `/anthropic/v1/messages`, while `bedrock-runtime` hosts the `InvokeModel` and `Converse` APIs. Amazon Bedrock serves Claude Fable 5.2 and Claude Mythos 5.2 on `bedrock-runtime` only, so the rules helper must use that endpoint for Claude Fable 5.2. For any other absent model, check the `bedrock-runtime` models too. AWS's "Endpoint availability by models" page, at `https://docs.aws.amazon.com/bedrock/latest/userguide/models-endpoint-availability.html`, shows which endpoint serves each model.